"Config tells you what could go wrong; metrics tell you what did." Claude wrote that line, preceded by the advice "query the data first, then theorize," after a human teammate drew a conclusion from a configuration file without first looking at the metrics. The teammate was Sachin Malhotra of Anthropic's Continuous Integration team, who said in an August 2026 article on Claude Tag as a CI/CD first responder that this was the entry he liked best in lessons.md, the on-call agent's log of resolved incidents.